An internal tool for a city council's staff needs short summaries of long meeting packets. The Ruby developer has uploaded a packet to Claude and assumes that some special endpoint exists for asking questions about stored documents.

The regular `client.messages.create` call does the job. A file uploaded through the Claude Files API is combined with an instruction in one user message: a document block pointing to the file's ID, and a text block with the request. In the Anthropic Ruby SDK (1.64.0 or later, no beta header), with `file` returned by `client.files.upload`:

```ruby
message = client.messages.create(
  model: :"claude-opus-5-6",
  max_tokens: 16000,
  messages: [{
    role: "user",
    content: [
      { type: "document", source: { type: "file", file_id: file.id } },
      { type: "text", text: "Summarize this document." }
    ]
  }]
)
```

Here the model is given as the symbol `:"claude-opus-5-6"`.